**Checking who sent an authorization code to an MCP client**

Two moments matter. Ahead of launching the browser, the client must store the `issuer` found in the metadata it has validated, such as `https://auth.your-server.com`. Ahead of trading the code for a token, it must compare that stored value with the one in the redirect, applying no normalization to either. An absent value is grounds for mandatory rejection when the authorization server has advertised that it sends one. The redirect parameter is `iss` (RFC 9207), and the rule binds Model Context Protocol (MCP, version 2026-07-28) clients using OAuth over HTTP.